A freelance translator named Pieter spent months getting the Claude app to suit his work. It remembers his clients, he has added skills, and his email is linked. He wants an assistant that reaches out to him on its own, but he dreads rebuilding all of that in a new tool.

He doesn't have to start over with Claude Duet (research preview), a proactive agent that he messages like a coworker. Claude Duet and the Claude app are two separate apps, but the same Claude is in both. Because Claude Duet runs on his existing Claude account, it has access to the memory, skills and connectors (his connected apps, such as email) that he already set up in Claude. Pieter signs in to Claude Duet with the account he already uses, and Claude Duet works from that context.